**`model`, `output_config.effort` and tools in a manual retry**

`model`, `output_config.effort` and tool features all depend on which Claude model receives a request, and a fallback model validates your own retry as it would any other request. Set `model` to the fallback model's ID on your platform. Choose an `output_config.effort` value from that model's effort levels. Use async tools only when the model supports them. Check forced tool use too: Claude Haiku 5.5 accepts it, whereas Claude Sonnet 5.5 rejects it.